A finished client project has left Mateo's agency with old agent runs taking up workspace quota. He would like the room back, though account managers sometimes ask to look up past work. Claude Managed Agents offers two ways to retire a resource. Archive keeps the record for audit and retrieval, tears down any live container, and stops the resource counting against workspace quotas. Delete removes the record entirely and exists for only some resources. Archive suits Mateo's case, as it does most workflows; delete is for times when the record must be gone, such as test cleanup. In Python, once the session is idle:

```python
from anthropic import Anthropic

client = Anthropic()
client.beta.sessions.archive(session.id)
client.beta.environments.archive(env.id)
client.beta.agents.archive(agent.id)
client.beta.vaults.credentials.archive(credential.id, vault_id=vault.id)
client.beta.vaults.archive(vault.id)
```

Archiving a vault, the per-user container of credentials, doesn't automatically archive its credentials, so they go first for a clean sweep.